Claude in Chrome is a good fit for vendor portals and customer systems. Examples include a procurement portal that has no API, a CRM behind single sign-on, and a customer support tool in which every ticket has to be triaged. Claude can navigate the portal in the Chrome browser, pull what is needed, and act on it the way the user would. Where a login is required, Claude relies on the session that the user has already authenticated.